**How new plugin source kinds get hardened**

When the Claude Code CLI adds a new kind of `source` for plugin marketplace entries, that kind receives security hardening automatically in marketplace CI. The reason is that the policy rules look at whatever fields an entry's `source` happens to carry. "Shape-agnostic" is the term for this property, and it describes the invariants (I1–I11) enforced by the `validate-plugins` composite action in the GitHub repository anthropics/claude-plugins-community.